Editors at a trade-analysis firm like the reports that their Claude Fable 5.1 agent writes, but finance says each one costs too much. The developer has started trimming report topics by hand. Claude Platform offers a more direct lever: effort, a per-request setting that trades cost for intelligence. When quality is fine and costs are high, try lower effort on the current model.

Anthropic measured Claude Fable 5.1 on DeepResearch Bench II, a rubric-graded research benchmark, over the 44 tasks that every setting answered and the judge fully graded. It scored 60.2% at `low` for $3.85 per task, 62.1% at `medium` for $4.77, and 62.5% at `high` for $6.10. Moving from `low` to `high` gained only 2.3 points (95% interval 1.3 to 3.3). The developer can rerun sample reports at `medium` and `low`, then ask the editors whether the difference shows.